The Allium connector for Claude works with blockchain data through SQL. Its Claude marketplace listing says it can find the right table in Allium's schemas and docs, and that it can run SQL across 135+ chains. Both abilities, locating a table and querying across chains, are part of how the listing describes querying and analyzing blockchain data in Claude with Allium.